**Two sites, their subdomains and a blank page**

Restricting Claude's browser to `example.com`, `iana.org`, subdomains of either, and `about:blank` takes one yes-or-no function, kept apart from the URL policy that calls it. Anthropic's Python example for the beta browser toolset names it `is_allowed` (TypeScript: `isAllowed`). Treat it as an illustration, since it isn't production grade.

```python
import re
from urllib.parse import urlsplit

ALLOWED_HOSTS = ("example.com", "iana.org")
SCHEME_PREFIX = re.compile(r"[a-z][a-z0-9+.-]*:", re.IGNORECASE)


def is_allowed(url: str) -> bool:
    if url.lower() == "about:blank":
        return True
    with_scheme = url if SCHEME_PREFIX.match(url) else f"https://{url}"
    try:
        parts = urlsplit(with_scheme.replace("\\", "/"))
    except ValueError:
        return False
    host = parts.hostname or ""
    listed = any(host == name or host.endswith(f".{name}") for name in ALLOWED_HOSTS)
    return parts.scheme in ("http", "https") and listed
```